**Headers accepted by the Update a Vault endpoint**

*Writing my own HTTP client for Claude's Managed Agents vaults. Which Anthropic-specific headers does the update call take?*

For `POST /v1/vaults/{vault_id}`, the Update a Vault endpoint of the Claude API's Managed Agents beta, three headers are defined, and each is marked optional:

- `anthropic-version`, a string
- `anthropic-beta`, an array of beta names
- `anthropic-workspace-id`, a string

Example requests send `anthropic-version: 2026-10-21` and `anthropic-beta: managed-agents-2026-04-01`. The example for Claude Platform on AWS also sends `anthropic-workspace-id: $ANTHROPIC_AWS_WORKSPACE_ID`. Alongside these, the Claude API example includes `Content-Type: application/json` and authenticates with `Authorization: Bearer $ANTHROPIC_API_KEY`.